Formative data from grades 6–12 usually confirms, rather than inverts, the starting assumption that below-level students have vocabulary and background knowledge gaps. The evidence worth requesting at these grades is exit ticket results or writing samples, specifically ones that reveal where students' inference or argument structure breaks down. Both that claim and the instruction for Claude to request such evidence come from rule R8 of the ELA reference in `k12-lesson-differentiation`, a skill in Anthropic's anthropics/k12-teacher-skills repository.